**Q: I remember Claude Code having something called routines, and I have `/routines` in my muscle memory. What's it called these days, and do I need to learn a new command?**

Routines were renamed: Claude Code now calls them cloud scheduled tasks. The command to know is `/schedule`, but your habit is safe, because `/routines` is an alias for `/schedule` and typing it gets you the same command. The place where the new name matters is search. Older docs, blog posts and community content still say "routines," while the current Claude Code docs are best searched with "cloud scheduled tasks."